**My beta workflow sets `max_turns` and `model` under `with:`. Where do those live in v1 of the Claude Code GitHub Action?**

They move into `claude_args`, the input that passes CLI arguments to Claude Code. When you upgrade `anthropics/claude-code-action` from `@beta` to `@v1`, take CLI options like these out of their own keys and write them as flags in one string:

```yaml
- uses: anthropics/claude-code-action@v1
  with:
    claude_args: "--max-turns 5 --model claude-sonnet-5"
```

So `max_turns` turns into `--max-turns`, and `model` turns into `--model`. Watch out for `custom_instructions`, which has no flag with a matching name and becomes `--append-system-prompt`.